On native builds of Claude Code from v2.1.229 to v2.1.231, a server's refusal of the voice dictation connection was reported late and under another name. Recording carried on, the hold-mode footer stayed at `listening…`, and only after the recording ended did `Voice connection failed` appear. The message those builds didn't display for the refusal was `Voice stream error: WebSocket upgrade rejected with HTTP <status>`.